A research technician has just been given a new workstation and wants to launch a sequencing analysis on it straight away. The nextflow-development skill in Anthropic's Bio-Research plugin, from the knowledge-work-plugins repository, requires a check of the machine first, because an nf-core pipeline will fail without a passing environment. Step 1 of its workflow is this command:

```bash
python scripts/check_environment.py
```

All critical checks must pass. If any fail, the skill tells Claude to provide fix instructions, and it lists fixes for Docker, Nextflow and Java problems. Its rule is stated plainly: "Do not proceed until all checks pass." The technician therefore cannot move on to choosing a pipeline while a check is still failing. If he later moves the job to a computing cluster, the skill points to references/troubleshooting.md for HPC/Singularity setups.